Whether a request enables the `resumption-2026-10-08` beta has no bearing on how two Claude Platform features stand under zero data retention (ZDR). Those features are message threads and Message Batches, and neither qualifies for ZDR in either case. The beta itself, called Resumable Messages, lets one assistant turn span several Messages API requests on select models, and it is ZDR-eligible, subject to the data retention requirements of the model in use.